A multiplayer agent operates as itself, with its own identity, and not as an extension of any one user. The Claude Academy course Building Effective Human-Agent Teams names identity as one key distinction between this kind of agent and a single-player agent, which has the credentials of the person using it and knows what that person knows.